`--allowedTools` and `--tools` are Claude Code launch flags that each take a list of tools. Claude Code 2.1.333 (November 30, 2026) changed both flags so that some lists supplied as several separate values stop the launch. The list belongs in a single value, with the tool names separated by commas inside quotes:

```
--allowedTools "Read,Edit,Write"
```